`apierr.StatusCode` and `apierr.RequestID` become readable once `errors.As` has unwrapped an error from the Claude API Go SDK into `apierr`, a variable of type `*anthropic.Error`. The first field carries the HTTP status of the failed response, for example 413 for a request that exceeds size limits. The second carries the ID of the request that failed.

```go
_, err := client.Messages.New(ctx, params)
if err != nil {
    var apierr *anthropic.Error
    if errors.As(err, &apierr) {
        fmt.Println(apierr.StatusCode, apierr.RequestID)
    }
}
```